In a board-game rules designer's assistant, each turn may include a behind-the-scenes consultation with a second model. The developer's history builder joins the text pieces of each reply into one string and appends that as the assistant turn, dropping everything else.

With the Claude API advisor tool (beta `advisor-tool-2026-03-01`), a consultation comes back as an `advisor_tool_result` block, and the next request should carry the full previous `response.content` with those blocks left in. In Python:

```python
messages.append({"role": "assistant", "content": response.content})
messages.append({"role": "user", "content": next_question})
response = client.beta.messages.create(
    **params,  # model, tools, ...
    messages=messages,
    betas=["advisor-tool-2026-03-01"],
)
```

Blocks that the app cannot read go back as well. An advisor such as Claude Opus 5.6 returns `advisor_redacted_result`, whose `encrypted_content` can only be replayed.